The analysis tool in Claude.ai was described by Anthropic, in its October 24, 2024 announcement, as a built-in code sandbox. In that sandbox Claude could write and run JavaScript to do complex math, analyze data and iterate on different ideas before sharing an answer. Anthropic presented the tool as building on Claude 3.5 Sonnet's coding and data skills.